`SENDABLE` on a supplier email, in Claude for Manufacturing's `supplier-quote-request` skill, is used only when nothing holds the draft. It means the email is ready for the buyer to send, and it never means that anything was sent. Where a supplier's address is missing, the skill calls for the placeholder `[recipient: not on file]` and forbids an invented address.